**Three contrasts in L'Oréal's conversational analytics with Claude**

L'Oréal built a multi-agent system in which Claude orchestrates 15+ specialized agents so that employees can question company data in natural language. The Claude Platform case study on L'Oréal sets this system against three alternatives.

**Custom dashboards versus direct questions.** An ad-hoc data question used to mean building a custom dashboard for it. Employees can now query the data directly by asking in natural language. The case study calls this a fundamental change in how L'Oréal's workforce can access and analyze information.

**One model versus purpose-built agents.** L'Oréal did not rely on a single model for all tasks. It built agents for specific functions, and Claude sends work to them:

| Kind of work | Handled by |
|---|---|
| Calculations | Dedicated calculator agent |
| Product dimensions | Product master data agent |
| Geography queries | Geography master data agent |

Semantic API agents and data retrieval systems are also among the components that Claude coordinates.

**Earlier GenAI approaches versus Claude.** On conversational analytics applications, L'Oréal's previous GenAI approaches reached 90% accuracy. The figure reported with Claude depends on where in the case study one looks, since the opening summary lists 99.9% and the outcome section states 99%. Both are compared with the same 90% baseline. According to the case study, the gain was building the trust and confidence that employees needed to take up these capabilities at scale.